A market-research tool has Claude run a long series of web searches. One response stops midway, ending in a search request with no results beneath it. The developer starts writing code to perform the search himself and supply an answer.

None of that is needed if `stop_reason` is `pause_turn`, which the Claude API can return when it pauses its server-side tool loop on a long turn. Such a response may end with a `server_tool_use` block whose tool has not run, but it never leaves a client `tool_use` block waiting for your code. Re-sending the assistant content unchanged continues the turn. In the Python SDK, with the same tools:

```python
continuation = client.messages.create(
    model="claude-opus-5-6",
    max_tokens=4096,
    tools=tools,
    messages=[*messages, {"role": "assistant", "content": response.content}],
)
```

A request that enables Resumable Messages (beta) continues with its resumption token.